**`advisor_redacted_result` as the sole form of advice for newer executors**

`advisor_redacted_result`, the encrypted payload of the Claude API's advisor tool (beta), is the only form that advice takes when the executor (the request's `model`) is `claude-opus-5-6`, `claude-opus-5-5`, `claude-opus-5`, `claude-sonnet-5-6`, `claude-sonnet-5-5` or any Fable or Mythos model. Every advisor (the `model` in the tool definition) that those executors accept encrypts its output. A plaintext advisor such as `claude-opus-4-8` pairs only with `claude-haiku-4-5`, `claude-sonnet-4-6`, `claude-sonnet-5`, `claude-haiku-5-5`, `claude-opus-4-6`, `claude-opus-4-7` and `claude-opus-4-8` executors.